**Q: Where do I see how close I am to my Claude limit?**

On a Pro, Max, Ultra, Team or seat-based Enterprise plan, open **Settings > Usage** (claude.ai/settings/usage). Progress bars there show how much of your five-hour session limit and your weekly usage limits you've consumed. The Ultra plan has one exception: verified accounts on Ultra won't see a five-hour session limit, so a missing session limit is expected in that case. Organizations on a usage-based Enterprise plan don't have specific usage limits, but they can track their consumption on that same page.